**Q: Zoom Linux Meeting SDK demo: after `make`, I run the binary from `build`, correct?**

No, the demo is run from `bin`. The Linux Meeting SDK guide in the partner-built Zoom plugin for Claude gives this sequence: enter the `demo` folder, run `cmake -B build`, change into `build` and run `make`, then move to the sibling `bin` folder and start the executable, which is named `meetingSDKDemo`.

```bash
cd demo
cmake -B build
cd build
make
cd ../bin
./meetingSDKDemo
```

In the guide's quick start, this build-and-run step comes after the SDK files have been copied into the project and the credentials have been written to `config.txt`.